**What top-level keys are in a session thread's JSON?**

*I'm sketching a parser for the Managed Agents thread object that the Claude API returns. Which keys should I expect at the outermost level?*

The example 200 response for the beta Get Session Thread endpoint (`GET /v1/sessions/{session_id}/threads/{thread_id}`) shows twelve:

- Identity and relationships: `id`, `type`, `session_id`, `parent_thread_id`, `workflow_run_id`
- State and timestamps: `status`, `created_at`, `updated_at`, `archived_at`
- Nested objects: `agent`, `stats`, `usage`

The grouping is only a reading aid, since all twelve sit side by side in the JSON. `agent` describes the agent on the thread, `stats` holds timing values in seconds, and `usage` holds token counts, cost and server tool request counts. This list reflects the example response, in which some of the keys are `null`.